**Full eval pass, every round**

A full eval pass covers every case in the eval set at the chosen rep count, meaning the number of times each case is repeated. The `/claude-api hillclimb` loop, which changes a Claude-powered app and re-measures it, performs such a pass in each round rather than scoring a subset. Using the entire set every time keeps all the scores in the history directly comparable with one another.